# Questions and answers: the mcp_oauth_validate endpoint

**What does it do?**
This beta endpoint of the Claude API, used with Managed Agents vaults, takes an MCP OAuth credential stored in a vault and tries it live against the MCP server that the credential is configured for. The route is `POST /v1/vaults/{vault_id}/credentials/{credential_id}/mcp_oauth_validate`.

**Which inputs pick the credential?**
Two path parameters do. `vault_id` identifies the vault holding the credential, and `credential_id` identifies the credential to validate.

**Which headers does the endpoint list?**
It lists `anthropic-version`, `anthropic-beta` and `anthropic-workspace-id`, each optional. `anthropic-beta` is an array of beta names, and the Managed Agents value used with this call is `managed-agents-2026-04-01`.

**What comes back?**
The result is a `BetaManagedAgentsCredentialValidation` object whose `type` is `"vault_credential_validation"`. It carries `credential_id`, `vault_id`, `has_refresh_token`, `mcp_probe`, `refresh`, `status` and `validated_at`.

**Which field gives the answer?**
The top-level `status` does. It is `"valid"`, `"invalid"` or `"unknown"`, and `"valid"` reports a successful authentication against the MCP server.

**How can one tell when the result was produced?**
`validated_at` is the date-time at which the probe was performed.

**Do `has_refresh_token` and `refresh` say the same thing?**
They answer different questions. `has_refresh_token` is a boolean that tells whether the credential has a refresh token configured. `refresh` holds details of the refresh-token exchange attempted on a 401 and is null when no refresh was attempted. A response can therefore show `"has_refresh_token": true` beside `"refresh": null`.